A paraprofessional is photocopying three versions of a science handout. He checks whether any notes meant for the teacher slipped in, and whether one group got a word list that the others lack.

Anthropic's `k12-lesson-differentiation` skill rules out both. Its science worksheets, with ids `worksheet_group_a`, `worksheet_group_b` and `worksheet_group_c`, contain no teacher notes, look-fors or rationale.

Four elements are pulled from `shared`, the common content store, so that they are identical across tiers by construction: the vocabulary, the CER (Claim, Evidence, Reasoning) sentence supports, the "If you finish early" anchor task, and the reflective prompt. The template pulls them with blocks such as `from_shared: vocabulary`, `from_shared: anchor_activity` and `from_shared: reflect_prompt`. The reflective prompt asks "What are you still wondering about?"